# Code review: tool handling in a hand-written Claude loop (Python)

A teammate's draft loop around `client.messages.create` in the Anthropic Python SDK gave Claude one tool, `zoom`, which magnifies part of an image. The comments compare it with the manual loop in the Claude Cookbook's zoom tool notebook.

**Comment 1: the trigger.** The draft decides whether to run tools by reading `stop_reason`. Look for `tool_use` blocks instead. A turn can emit a complete call and then hit the token cap, and that call still needs its result.

**Comment 2: unchecked names.** Every call goes straight to the zoom handler. Dispatch on `block.name`, and answer an unknown name with an error result so that a model which hallucinates a tool can recover.

**Comment 3: transcript order.** The assistant turn must be appended first. Results then travel together in one user message, one `tool_result` per call, each tied to its call by `tool_use_id`.

**Comment 4: the return value.** The draft returns only the last text block. Models that think can emit several text blocks, and the answer may sit in an earlier one, so join them all.

**Comment 5: types.** `anthropic.types` offers `ContentBlockParam`, `ImageBlockParam`, `MessageParam`, `TextBlockParam` and `ToolResultBlockParam` for annotating these structures.

The revised loop body, with the zoom execution abbreviated:

```python
tool_calls = [block for block in response.content if block.type == "tool_use"]
if tool_calls:
    messages.append({"role": "assistant", "content": response.content})
    tool_results: list[ToolResultBlockParam] = []
    for block in tool_calls:
        if block.name != "zoom":
            tool_results.append(
                {
                    "type": "tool_result",
                    "tool_use_id": block.id,
                    "content": f"Unknown tool: {block.name}",
                    "is_error": True,
                }
            )
            continue
        result = ...  # run the zoom handler
        tool_results.append(
            {"type": "tool_result", "tool_use_id": block.id, "content": result}
        )
    messages.append({"role": "user", "content": tool_results})
    continue
```

Once the pause and token-cap checks have also passed, the function ends with:

```python
return "\n".join(block.text for block in response.content if block.type == "text")
```